**I assumed I'd have to recreate the containers every time the tunnel gets a cert from a new CA. True?**

No, recreating them is the fallback. After setup runs during a certificate authority (CA) replacement on a Docker Compose install of a Claude Enterprise MCP tunnel, watch the proxy's log from the deployment directory:

```bash
docker compose logs --since 1h mcp-proxy
```

Repeat the command until `TLS certificate reloaded` appears. Read the time on that line, because it only counts if it's later than the setup run. Should 2 minutes pass without such a line, create the proxy and tunnel client containers again. Installs with added hosts have one more job, which is copying the new certificate to every one of those hosts.